**Mixing other tool types into an async agent**

An agent built on Claude's async tools often needs other capabilities in the same request. Some are permitted with the restriction that their own calls are never async, which is the case for programmatic tool calling, server tools and the MCP connector. Another is permitted but can trigger a 400 error. That happens when the wait tool, a running result or a late result is present and the `model` set for the advisor tool lacks support for async tools.